# Review thread: adding a second city to a Ruby weather agent

The pull request drives the Ruby SDK's tool runner (beta) one step at a time. `GetWeather` is the team's existing tool class.

```ruby
runner = client.beta.messages.tool_runner(
  model: Anthropic::Model::CLAUDE_OPUS_5_6,
  max_tokens: 1024,
  max_iterations: 10,
  tools: [GetWeather.new],
  messages: [{role: "user", content: "What's the weather in San Francisco?"}]
)

message = runner.next_message
runner.feed_messages([{role: "user", content: "Also check Boston."}])
runner.params.update(max_tokens: 2048)
runner.run_until_finished
```

**Blocking, on the `feed_messages` line.** Drop the brackets. `feed_messages` accepts a splat, not an array:

```ruby
runner.feed_messages({role: "user", content: "Also check Boston."})
```

**Author asked:** should the first assistant message be appended before the follow-up? No. When `next_message` returns, that turn's assistant message and tool result are already in `runner.params[:messages]`. Taking over the history by reassigning `runner.params[:messages]` happens only inside an `each_message` or `each_streaming` block, and this code uses neither.

**Approved, on the `params.update` line.** The output token limit may change during the loop, and this call changes it in place. `run_until_finished` then carries the conversation to the end.

**Author asked:** why not rewrite the opening question to name both cities? Content that the runner has already sent should be left alone, for two reasons. The runner uses a message thread by default where threads are available, and a thread doesn't permit edits to the system prompt, the tools, or the fixed parameters. Creating the runner without a thread removes that limit. Separately, on models with preserved thinking, editing an earlier message invalidates the thinking blocks after it. Appending the Boston request leaves the sent content untouched.